**Questions and answers: page size and paging in the Claude Code Analytics API**

*We have 15 developers. Can we skip pagination?*

Headcount is not record count. The Claude Code Analytics API (`/v1/organizations/usage_report/claude_code`, part of the Admin API) emits one record per combination of dimension values. An actor, meaning a user or an API key, gets a separate record for each combination of `terminal_type`, `customer_type`, `subscription_type` and `is_remote` on that day. If all 15 developers use two terminals, the day holds 30 records, which exceeds the default page size of 20.

*How large can a page be?*

The optional integer `limit` sets records per page, and 1000 is its ceiling. Leave it out and each page holds up to 20 records.

*How do we know that we have everything?*

Check `has_more`, which sits at the top level of the response next to `data` and `next_page`. A value of `true` means that another request is needed, with `next_page` supplied as the `page` parameter. A value of `false` ends the loop. A final page closes like this:

```json
{
  "data": [],
  "has_more": false,
  "next_page": null
}
```

The `data` array is emptied here only for brevity.

*New activity arrives while our job is paging. Will records repeat or go missing?*

No. The cursor encodes where the last record was, and each pagination session holds a consistent data boundary. Data that arrives mid-session doesn't cause skipped or duplicated records.

*We still see the same email address twice. Is that a paging bug?*

Compare the dimensions of the two records. The same person in `vscode` and in `tmux` is two legitimate records, and the person's daily total is their sum.